During a review, a security engineer asks how an MCP authorization server can know that the address where it sends users after sign-in really belongs to the app named on the consent page. With self-registration, anyone can type in any address.

OAuth Client ID Metadata Documents answer much of this, according to Model Context Protocol proposal SEP-991 (created 2025-07-07, Final, a historical record; the current specification is authoritative). The client hosts a JSON document at the HTTPS URL that is its `client_id` and lists its `redirect_uris` there. SEP-991 says the document cryptographically binds those redirect URIs to the client identity via HTTPS. A server can then trust that they are controlled by the client and not supplied by an attacker, which prevents the redirect URI manipulation attacks common with self-asserted registration.

The engineer should record one exception: by themselves, these documents cannot prevent localhost URL impersonation.